An interactive fiction studio generates novella drafts with Claude. Its backend caps every outbound request at five minutes in total, so long drafts are dropped before the Claude API finishes responding, even though the SDK is set up to continue paused turns.

The studio uses Resumable Messages, the beta feature (header `resumption-2026-10-08`) in which a long response pauses and returns a resumption token for a later request. One of the points where the API can pause a turn is the server timeout. A client that limits the time of a whole request should set that limit to the server timeout or higher, so that it waits for the response. This holds for manual resuming and also when the SDK resumes automatically, for example through `BetaAutoResumeMiddleware` in Python. If a request can't run for 60 minutes, the studio can shorten the server timeout so that turns pause sooner.